Reading a run log, Mei notices a long gap between two time readings shown to one agent, covering a single response that used tools on the server. She suspects a bug in her Python harness. The Claude Cookbook recipe "Multi-agent teams under latency pressure and budgets" describes this as a limit of the mechanism. The harness, meaning the code that calls the Messages API for each agent, shows elapsed time by appending a clock line such as `[elapsed 252s]` to the newest user message, and it can do that only between API calls. While a response is being sampled on the server, including any server-side tools it runs there, nothing can be injected. The agent works from the last clock line it saw until the call returns, and only the next request carries a newer one.